Does prompt caching in Java require choosing a cache lifetime? It does not, because the time-to-live (TTL) setting is optional in the Claude Java SDK. Both of these lines build a cache control object for a Claude API request:

```java
CacheControlEphemeral.builder().build();
CacheControlEphemeral.builder().ttl(CacheControlEphemeral.Ttl.TTL_1H).build();
```

A developer who does state a lifetime picks between one hour, written `Ttl.TTL_1H`, and five minutes, written `Ttl.TTL_5M`. Those constants are nested in the class that carries cache control, `CacheControlEphemeral`, whose package is `com.anthropic.models.messages`.